Drafting chess lessons, a coaching app's agent consults a second model on tricky endgames, and each finished lesson is evaluated against a stated goal. The developer wants to change how tools run and wonders whether these two helpers change too.

In Claude Managed Agents (beta, header `managed-agents-2026-04-01`), the second model is an advisor model and the check is an outcome evaluation. A session with async tools supports both. Async tools don't apply to the advisor's thread or to the thread of an outcome evaluation, so he shouldn't plan on async behavior there.

One timing detail shows up in the interface. A thread stays `running` while it consults an advisor, and a message can wait for the advice. A coach who types a note during a consultation might see a delay before the agent takes it up.